**A review found problems but nothing was fixed**

A hydrologist gets her streamflow analysis back in Claude Science and immediately types a follow-up about axis labels. Later she sees that the automatic check found a mistake, but the mistake is still in the results.

She has auto-review turned on, the Claude Science feature that checks Claude's answer, figures, and files after an analysis in which it ran code. A line under Claude's answer shows the review's progress and how it ended. If a user sends a message while a review is running, Claude doesn't fix what the review finds, and her quick follow-up did exactly that.

To have Claude fix what the latest review found, she selects **Fix all** on that review's line. The fix counts toward her usage. Next time, she can watch the line and wait for the review to end before sending a message.